**Q: We already pay for a Team plan, so I figured Claude Ship's pull request reviews and fixes come out of the usage that's included. Correct?**

No. Each Claude Ship agent is billed separately from your plan's included usage. Code Review, PR Steward, and Claude Approvals, the three agents that work on GitHub pull requests, are billed on token usage through your organization's usage credits. This holds on both plans that offer Claude Ship, Team and Enterprise.

A few details matter for budgeting. PR Steward, which is in public beta, has no spend limit of its own until you set one. Claude Approvals, also in public beta, is billed even in observe mode. Turning off usage credits doesn't stop an agent that is on, so to end its charges you turn off the agent itself.